A scientist who wants an organized way to learn to work with AI can follow a structured program on Claude Academy. Its stated aim is teaching people to approach their scientific work in an AI-fluent way, and it is written for working life scientists. The program is called AI Fluency for Scientists, and it is offered in beta.